"— not shown on file provided" is the placeholder text for missing data in the analyst handoff template of the prospect-intake skill in Claude for Financial Advisors, an Anthropic plugin. It fills six fields when the value is absent: custodian/provider, statement/export date, share quantity, value, cost basis and fees. The holdings row shows the pattern:

```
| [ticker/fund name] | [qty, or "— not shown on file provided"] | [$, or "— not shown on file provided"] | [$, or "— not shown on file provided"] | [$, or "— not shown on file provided"] |
```